**Q: I'm new to Zoom's API and I'm writing a job that runs on a schedule overnight. Nobody will be around to click "allow". How should it authenticate?**

Use Server-to-Server OAuth. The authentication-flows guide in the partner-built Zoom plugin (part of Anthropic's knowledge-work-plugins repository) labels this flow "Recommended for Backend". It requires no user interaction, and the guide calls it best for automation, scheduled tasks and backend services.

The other supported flows all depend on a person. Authorization Code and Authorization Code + PKCE run through a user consent flow, and Device Code has the user enter a code on a separate device. An overnight scheduled job falls under the cases the guide names for Server-to-Server OAuth.